A solo wealth adviser spends the first week of every quarter assembling the same kind of document for each family she serves: how their money did, where it is invested, and what happened in the markets. She wants to know whether Anthropic has published anything built for that chore.

It has. The client-report skill sits inside the meeting-prep-agent plugin of the GitHub repository anthropics/financial-services, at this path:

```
plugins/agent-plugins/meeting-prep-agent/skills/client-report/SKILL.md
```

The skill generates professional client-facing performance reports with portfolio returns, allocation breakdowns and market commentary, and it is described as suitable for quarterly or annual distribution. The repository's contents can be installed as a Claude Cowork plugin or deployed through the Claude Managed Agents API. Its README states that the agents draft work product for review by a qualified professional, so the adviser remains responsible for verifying each report.